# Code review: three signature mistakes with Anthropic's Go SDK

A pull request for an internal tool built on anthropic-sdk-go contained these calls:

```go
ws, err := client.Organization.TelemetryDestinations.Workspaces.Add(ctx, destinationID, addBody)
check, err := client.Organization.TelemetryDestinations.Test(ctx, destinationID, testBody)
results, err := client.Beta.Messages.Batches.ResultsStreaming(ctx, messageBatchID, resultsQuery)
```

**Line 1, wrong ID.** The positional string of `Workspaces.Add` is the workspace ID, and the same holds for `Workspaces.Remove`. The confusion probably came from `Workspaces.List`, which does take the destination ID: `List(ctx, destinationID, query anthropic.OrganizationTelemetryDestinationWorkspaceListParams)` calls GET /v1/organizations/telemetry_destinations/{destination_id}/workspaces and returns `*pagination.PageCursor[anthropic.TelemetryDestinationWorkspace]`. `Add` (POST) and `Remove` (DELETE) target the longer path /v1/organizations/telemetry_destinations/{destination_id}/workspaces/{workspace_id}. Both IDs are plain strings, so the compiler accepts the swap. The body of `Add` is `anthropic.OrganizationTelemetryDestinationWorkspaceAddParams`, and a success yields `*anthropic.TelemetryDestinationWorkspace`.

**Line 2, extra argument.** `Test` has no params struct. It sends POST /v1/organizations/telemetry_destinations/{destination_id}/test from the context and destination ID alone, and it returns `*anthropic.TelemetryDestinationTestResponse` together with an error.

**Line 3, too many return values.** The beta method `ResultsStreaming` reads the results of a message batch from GET /v1/messages/batches/{message_batch_id}/results. The other beta batch methods return a value and an error, but this one returns only `*jsonl.Stream[anthropic.BetaMessageBatchIndividualResponse]`. Its query type is `anthropic.BetaMessageBatchResultsParams`.

The corrected version:

```go
ws, err := client.Organization.TelemetryDestinations.Workspaces.Add(ctx, workspaceID, addBody)
check, err := client.Organization.TelemetryDestinations.Test(ctx, destinationID)
results := client.Beta.Messages.Batches.ResultsStreaming(ctx, messageBatchID, resultsQuery)
```